Matching an answer to the request that prompted it comes down to one identifier. If a Claude 4 or later model asks for a memory operation in a `tool_use` block whose `id` is `toolu_01D5E6F7G8H9I0J1K2L3M4N5`, the application performs the operation on its own storage and repeats that value in the reply:

```json
{
  "type": "tool_result",
  "tool_use_id": "toolu_01D5E6F7G8H9I0J1K2L3M4N5",
  "content": "Here's the content of /memories/customer_service_guidelines.xml with line numbers:\n     1\t<guidelines>\n..."
}
```

The Claude API memory tool calls this reply a `tool_result` block, and the field carrying the match is `tool_use_id`.